**File Expiry in the Claude Files API (Java)**

An expiry is the moment at which a file uploaded to the Claude Files API expires. In the Anthropic Java SDK, it is set during upload with the parameter `expiresInSeconds` on `FileUploadParams.builder()`. The value is a whole number of seconds, measured from the time of the upload. The shortest permitted lifetime is 3,600 seconds, or 1 hour, and the longest is 7,776,000 seconds, or 90 days.

The example below gives a PDF a lifetime of one day by passing the long value `86400L`. It calls `client.files()` with no beta header, which needs SDK 2.56.0 or later.

```java
import com.anthropic.models.files.FileMetadata;
import com.anthropic.models.files.FileUploadParams;
import java.nio.file.Paths;

FileMetadata temporary = client.files().upload(
    FileUploadParams.builder()
        .file(Paths.get("/path/to/doc.pdf"))
        .expiresInSeconds(86400L)
        .build());
System.out.println(temporary.id() + " " + temporary.expiresAt()); // an Optional
```

The returned `FileMetadata` reports the expiry through `expiresAt()`. That method yields an `Optional`, and the `Optional` is empty when the file has no expiry.

Two properties make the choice of duration important. The expiry is fixed at upload, so it can be neither extended nor shortened afterward. In addition, a Claude API message that references the file after it has expired fails. A developer therefore picks a lifetime that covers the whole period during which messages will point to the file's ID. A task that runs for three days, for example, outlasts the one-day value shown above.